Users of Claude Desktop on 3P who sign in through AWS IAM Identity Center need a permission set that allows them to run Claude. For Bedrock, that set must grant `bedrock:InvokeModel*`. Claude Platform on AWS requires three actions instead: `aws-external-anthropic:CreateInference`, `sts:GetWebIdentityToken` and `sts:TagGetWebIdentityToken`. The 12-digit AWS account ID goes in `inferenceBedrockSsoAccountId`, and the administrator enters the permission set's name in the string key `inferenceBedrockSsoRoleName` (app label "AWS SSO role name"), which has been supported since 1.6259.0.